Procurement teams planning Claude workloads often check whether the money will help satisfy an existing agreement with their cloud provider. If that agreement is a Google Cloud spend commitment, look at how the company's other Google Cloud Marketplace purchases count toward it. Claude usage follows that same treatment when it runs through Claude Models on Google Cloud (Anthropic managed), which is subscribed to and billed in Google Cloud Marketplace.